`/compact` is the Claude Code command that runs compaction manually.

```
/compact
```

Compaction summarizes important details and removes unnecessary tool call results. The command applies it to everything up to that point in the session, freeing space in the context window (Claude's finite working memory) while keeping a memory of the earlier work. It is the same process that Claude Code triggers automatically near the context limit, and it has the same drawback: some details can be lost.